A product manager trying Anthropic's computer-use-best-practices demo from claude-quickstarts sees the setup check report that her key is missing. Her first thought is to paste it into the chat and have Claude put it where it belongs.

The demo's `first-run` skill, the instructions Claude follows when guiding a first run, lays out a different path. When `ANTHROPIC_API_KEY` is missing, Claude is told to copy `.env.example` to `.env`. It then asks the user to open `.env` in their own editor and paste the key there, and it waits until the user confirms.

Two things are ruled out: Claude is not to ask for the key in chat, and it is not to edit `.env` for the user. The skill's rule is that the API key must never appear in the conversation or in Claude's context.